**Q: SharePoint and OneDrive read tools in the local M365 connector? Need to pull items from a list.**

For list items, the local Microsoft 365 connector for Claude Desktop has `sharepoint_get_lists` and `sharepoint_get_list_items`, which find the lists and the pages library of a SharePoint site and read a list's items. If Claude first has to locate the site, `sharepoint_find_site` does that, but it requires Claude Desktop 19.39161.0 or later. For general searching across SharePoint and OneDrive, the connector provides `sharepoint_search` and `sharepoint_folder_search`. These tools only read; changing list items takes the `Sites.ReadWrite.All` write scope.